**Worked Example: A Product Manager and a Long Meeting in Otter**

Consider a hypothetical product manager whose team has just ended a long, information-dense planning meeting. The steps below apply the capabilities that Anthropic's case study attributes to Otter, an AI Meeting Assistant.

1. **The transcript is processed.** Long transcripts depend on the model's context window, meaning how much text it can take in at once. The case study says Claude's 200K context window, for a model version it does not name, dramatically improved Otter's ability to process them. Richard Tasker, Otter's Director of Product Management, recalled that the team "had to make compromises in our solution" when testing other models, constraints that the larger window removed.

2. **A summary and action items appear.** Otter combines Claude with its proprietary AI models to summarize the discussion, identify action items and extract insights automatically.

3. **The manager asks a question.** A natural language query, such as what was decided about the release schedule, surfaces the relevant insight. The case study lists product managers, researchers and consultants as users who save time on information retrieval and follow-up this way.

4. **The team continues in Channel Chat.** This part of Otter's AI-powered Chat hosts targeted, topic-specific discussion with both colleagues and AI, so the team can take up the schedule question there.

5. **No recap meeting is needed.** Tasker said, "Having meetings summarized and actions identified removes that legwork," adding that teams do not need another meeting to go over the last one.